**Starting voice mode in the Claude mobile app**

Voice mode, the feature for spoken conversations with Claude, starts on iOS and Android in four steps. Open the Claude app on the device. Tap the voice mode icon in the text input field, which is the sound wave symbol next to the microphone icon. Choose a voice to personalize the experience. Then start speaking to begin the conversation.